An admin screen for a coworking-space app has two buttons still to be wired up: "Add recurring report" and "Edit recurring report". The developer reaches for `PUT` or `PATCH` out of habit for the second one.

Recurring agent jobs are scheduled deployments in Claude Managed Agents (beta): each runs an agent on a cron schedule and creates a session per firing. Both buttons map to `POST` requests, and the path tells them apart:

```
POST /v1/deployments
POST /v1/deployments/{deployment_id}
```

The first is CreateDeployment, which makes a new scheduled deployment. The second is UpdateDeployment, which changes the configuration of an existing one, identified by its `depl_` ID. Both need `anthropic-beta: managed-agents-2026-04-01`. The Python and TypeScript SDK equivalents are `client.beta.deployments.create` and `client.beta.deployments.update`, which set that header automatically.